**Q: GLBA data in a DPA: what does the privacy-legal plugin's dpa-review skill want to see?**

When processing touches financial account data or consumers' "nonpublic personal information" (NPI), the data covered by GLBA / Reg P, the dpa-review skill in Anthropic's claude-for-legal repository says the Data Processing Agreement needs four things:

1. An NPI-sharing restriction consistent with 15 U.S.C. § 6802(a)-(c) and Reg P, meaning no sharing for marketing to non-affiliated third parties without opt-out / opt-in.
2. Safeguards language aligned with the Safeguards Rule (16 C.F.R. Part 314).
3. Incident notification that reaches FTC/OCC timing where applicable.
4. A clean carve-out, so that a CCPA § 1798.145(e) exemption doesn't accidentally waive GLBA-level obligations.